The volunteer coordinator of a community food bank has a to-do list that never sits still. New pickups appear, a delivery changes, and a cancelled fundraiser leaves entries that should be removed. He wants to know whether an add-on for Claude covers the whole life of such items or only adds new ones.

The xTiles plugin, listed in the Claude marketplace, has five task tools:

- `xtiles_create_tasks`
- `xtiles_get_task`
- `xtiles_list_tasks`
- `xtiles_update_task`
- `xtiles_delete_tasks`

Going by their names, these span creating, fetching, listing, updating and deleting tasks. The new pickups correspond to `xtiles_create_tasks`, the changed delivery to `xtiles_update_task`, and the cancelled fundraiser to `xtiles_delete_tasks`. The five are part of the 24 tools that the xTiles listing names, and the plugin is installed through its "Add to Claude" link.